Version 2.1.0 of Anthropic's `mcp-tunnel` chart installs the tunnel stack for Claude Platform MCP tunnels (research preview) on Kubernetes as a single Deployment. The chart lives in an OCI registry, and its defaults are the starting point for configuration. This command saves them to a local file that you then edit:

```bash
helm show values \
  oci://us-docker.pkg.dev/anthropic-public-registry/charts/mcp-tunnel \
  --version 2.1.0 > values.yaml
```